**Which requests a Google-managed project's encryption key covers**

Two kinds of request fall under the project-level encryption key of a Google-managed project: a request that names no user profile, and a request whose user profile has no key of its own for that project. The key lives in the customer's Google Cloud KMS, and it is set region by region. In the Claude API's beta Data Controls API, this is the customer-managed encryption key (CMEK) control, `BetaGoogleManagedProjectCMEKControl`, whose two variants are `BetaGoogleManagedProjectCMEKDisabled` and `BetaGoogleManagedProjectCMEKEnabled`.